A manufacturing firm runs two internal MCP servers, one for engineering documents and one for parts inventory. Both sit behind a Claude Enterprise MCP tunnel, and the engineer wonders whether one address in claude.ai can cover the pair.

It can't: every MCP server gets a custom connector of its own, so this firm needs two. The engineer builds each connector URL from three pieces, which are the route name, the tunnel domain shown on the tunnel's page, and the server's path. With the route `docs`, the domain `abc123.tunnel.anthropic.com` and the path `/mcp`, the result is:

```
https://docs.abc123.tunnel.anthropic.com/mcp
```

If the firm later deploys another install of this same tunnel, say in a second cluster, the existing connectors remain sufficient. The engineer skips every server that already has one.